**Linking Azure for the Cyber Verification Program**

Azure linking in Anthropic's Verification Portal lets Microsoft Foundry users apply to the Cyber Verification Program (CVP) with a cloud account. On the Linked accounts page, the applicant enters two values: the subscription ID and the directory (tenant) ID. The setup step has a required order. A Claude model must be deployed in Microsoft Foundry first, and only then does the applicant run the commands that the portal shows.